Settings outside the Claude Tag API's management stay unlocked under Claude Tag read-only mode, which refuses certain manual changes in claude.ai and Slack. An organization owner can still change such a setting, and so can other people who are able to save it on a channel. There is a side effect: saving an allowed setting on a channel can set that channel up, so it appears in the API's list of channels. The Claude Tag API is in beta and open only to Claude Enterprise organizations.